No error warns a platform that it is sending a customer's Claude API requests through the wrong workspace. That matters for end customers, the platform's customers whom Anthropic approved for zero data retention (ZDR), since an approval can later be withdrawn. Scheduled checks are how the platform notices the change. An end customer who has lost the `active` status goes back to the workspace with 30-day retention. The value to recheck on each user profile is the status of `data_retention_exemption`.